**Q: Weren't all the February 2026 Cowork plugin improvements limited to Enterprise customers?**

No, availability depended on the feature. In Anthropic's February 24, 2026 release, all user experience updates for plugins were made available to all Cowork users. Three admin features were narrower: company branding, provisioning, and MCP controls, where MCPs is the label Anthropic also gives to connectors. Those were made available to Team admins as well as Enterprise admins, so even they weren't Enterprise-only. A separate part of the release, Claude working across Excel and PowerPoint, came as a research preview for all paid plans on Mac and Windows.